Midway through a billing cycle, a game studio of eight people loses its sound designer to another company. Kofi, who runs operations, wonders whether the money paid for the designer's Claude access is simply gone for the rest of the period.

On a Claude Team plan, the answer depends on the seat. Five members are included by default, and further members occupy additional seats. When a removed member occupied an additional seat beyond those five, the organization receives a prorated credit for the current billing cycle, meaning a credit in proportion to part of the cycle instead of the full amount. If the sound designer held one of the studio's additional seats, removing them earns that credit. Timing deserves some care, because removal ends the designer's access to Claude immediately.